An administrator at a real-estate listings site learns that a contractor has already halted the photo-captioning agent he created. She wants the agent to stay stopped until she has reviewed what it did, and she worries that he will restart it as soon as he thinks the problem is solved.

On a self-hosted Claude Managed Agents server she can take over the pause by pausing the same agent again with her administrator credentials, through `POST $ANTHROPIC_BASE_URL/v1/agents/{agent_id}/pause`. When an administrator pauses an agent that a non-administrator already paused, the pause becomes the administrator's. Under the built-in roles, only an administrator can then lift it, so the contractor no longer can.

She should use the HTTP request, because the console's **Pause agent** route applies only to agents that aren't archived or paused. The server API key also counts as an administrator.